**Q: My script tested a telemetry destination and got HTTP 200, so the destination is working, right?**

Not necessarily. For the Claude API's beta Test a Telemetry Destination endpoint, the response is 200 whether or not the destination answered with a 2xx status.

```
POST /v1/organizations/telemetry_destinations/{destination_id}/test
```

The outcome of the test span is found in the response's `result`. Its type is either `success` or `failure`, and a `failure` gives the reason in `error`. A script should therefore inspect the type of `result` rather than treat the 200 status as proof that the OpenTelemetry destination accepted the span.